A tabletop role-playing app runs a game-master agent in a fresh session for every play night. To keep the story straight, the developer saves a summary file, uploads it again before the next session, and hopes nothing was lost.

Claude Managed Agents has a resource kind for this. A session can have three kinds attached: files, GitHub repositories and memory stores. Files suit the rulebook and a repository suits the app's scenario scripts, but the kind that provides memory persisting across sessions is the memory store, attached with `type: "memory_store"`. Attaching the campaign's store to each new session replaces the upload routine.

A session accepts at most 8 memory stores, so a separate store for every player works only for small tables. Memory stores also behave differently in a self-hosted sandbox, where tools run in your own infrastructure.